**`forced_tool_choice_supported` and `inference_geo_supported`**

Both fields declare what a model accepts, and both appear in a `models.settings` entry on a self-hosted Claude Managed Agents server. `forced_tool_choice_supported` covers requests that force the model to call one tool. The server sends that kind of request solely to run a `web_search` or `web_fetch` call, and with `false` it never forces a tool on the model. `inference_geo_supported` is independent of tools and states whether the model accepts `inference_geo`.